**Code review: a teammate's connector commands for Claude Code**

These lines were proposed for adding remote MCP (Model Context Protocol) servers to a claude.ai account as connectors with `claude mcp add --web`. The command needs a claude.ai login and Claude Code v2.1.330 or later on Pro, Max, or Ultra, or v2.1.332 or later on Team or Enterprise.

```bash
claude mcp add --web https://mcp.notion.com/mcp notion
claude mcp add --web tracker http://tracker.example.com/mcp
claude mcp add --web shop https://bücher.example/mcp
claude mcp add --web crm "https://crm.example.com/mcp?token=abc123"
```

**Line 1.** The arguments are reversed. The name comes first and the full `https://` address second:

```bash
claude mcp add --web notion https://mcp.notion.com/mcp
```

**Line 2.** `--web` doesn't accept an `http://` address. Either change the address to `https://` or add this server to the Claude Code configuration with `--transport http`.

**Line 3.** The host name has to be ASCII. The message `--web needs the host name in ASCII` displays the form to use, so copy it into the address.

**Line 4.** The quotes are right, because the address contains `?`. The token is the problem. When an address appears to carry a secret, the command stops with `That address looks like it has a secret`. Take the secret out and retry, or use claude.ai/customize/connectors as the message directs.

**General notes.** All four names fit the limit of 1 to 128 characters. Don't append extra options later: `--web takes only a name and an https address` means you remove the options it names, or drop `--web` for `--transport http`, which is also where a scope, headers, or OAuth options are set. Should any line print `claude.ai connectors connect from Anthropic's servers`, move that server to `--transport http` as well.